For a period-over-period look at Google Ads and Microsoft Advertising campaigns, the Adspirer Search Ads plugin for Claude offers a read-only scorecard. It sets the campaigns against the previous period and identifies the top problems together with next actions. Users obtain this scorecard with the `/performance-review` command.